Security and risk leaders who want to put autonomous AI agents to work in an enterprise have a practical framework from Anthropic, dated May 27, 2026. It describes the new threats, lays out a Zero Trust architecture in tiers, and explains defensive operations designed for attacks that AI has accelerated. Anthropic released it in association with the Claude Security product, under the title "Zero Trust for AI agents."